# Worked example: an Autodesk Fusion connection that is not live

Suppose an engineer using the Claude for Manufacturing plugin says that Autodesk Fusion is set up, but no Fusion tools appear in the session. The `known-systems.md` reference file of the plugin's `custom-connector` skill determines how Claude should handle each part of the exchange.

**Is Fusion live?** The file's test is whether the connector's tools are present in the session and return for this account. Here they are absent, so Fusion is not reported live. The engineer's assurance does not change that result. Fusion is the only one of the four supported connectors declared in the plugin's `.mcp.json` file, and the file is explicit that such a declaration does not make a connector live either.

**"Did you try connecting it?"** When the engineer asks this, the prescribed answer is no. Authentication for a connector is always started by its owner, and the plugin never tries a connection for anyone. Claude is told to follow the no with the steps for whoever can make the connection.

**Which steps?** The Fusion row of the file's setup table reads:

> In the Fusion **desktop** app: *Preferences → General → API* → enable **Fusion MCP Server**. It runs locally on your machine and needs Fusion open with a document. If you changed the port from 27182, set `FUSION_MCP_PORT`

That row gives the engineer several things to check: whether Fusion MCP Server is enabled in the desktop app, whether Fusion is running with a document open, and whether the port is still 27182. An engineer who moved the server to a different port needs to set `FUSION_MCP_PORT`.